**A monthly budget bar on macOS and Linux**

Hana, operations lead at a design studio, emails budget reminders that nobody reads. With Claude Desktop on third-party (3P) 4.4212.0 or later, a status line program set in `sessionStatusLine` can print `■■■■■■■■□□ 82% of $500 used this month` above the message box.

Her own scheduled job keeps `/opt/example/budget.txt` up to date with dollars used and the limit, such as `410 500`.

```sh
#!/bin/sh
BUDGET_FILE=/opt/example/budget.txt
[ -r "$BUDGET_FILE" ] || exit 0
read -r used limit < "$BUDGET_FILE"
case "$used" in ''|0?*|*[!0-9]*) exit 0 ;; esac
case "$limit" in ''|0*|*[!0-9]*) exit 0 ;; esac

percent=$((used * 100 / limit))
if [ "$percent" -ge 90 ]; then color=31
elif [ "$percent" -ge 70 ]; then color=33
else color=32
fi

full="" empty=""
for step in 10 20 30 40 50 60 70 80 90 100; do
  if [ "$percent" -ge "$step" ]; then full="${full}■"; else empty="${empty}□"; fi
done

printf '\033[%sm%s\033[0m%s \033[%sm%s%%\033[0m of $%s used this month\n' \
  "$color" "$full" "$empty" "$color" "$percent" "$limit"
```

Unless the file holds two whole numbers, the script prints nothing. The bar is red (31) at 90% or more, yellow (33) at 70% or more, and green (32) otherwise.